Harness notices, such as reminders generated by an agent's own code, go in a separate mid-conversation system message on Claude Sonnet 5.5 and Claude Haiku 5.5. That message follows the `user` message holding the tool results and the user's words, and a notice never shares a block with those words. Both forms only append, so neither affects the preserved-thinking check on unchanged history. Claude Sonnet 5.5 can ignore instructions and reminders that come after every tool result, so don't send one each time.

```text
user:   tool_result, text (user's words)
system: harness reminder
```